**Two `tool_use` blocks from the browser toolset arrived together. Does that mean two separate API requests to answer them?**

One request does it. Claude's browser use tool (`browser_toolset_20260801`) needs one `tool_result` per `tool_use` block, and both results go in the same `user` message. Each result carries the `tool_use_id` of the call it answers and echoes `toolset_name`:

```json
{
  "role": "user",
  "content": [
    {
      "type": "tool_result",
      "tool_use_id": "toolu_01NRLabsLyVHZPKxbKvkfSMn",
      "toolset_name": "browser",
      "content": [
        { "type": "text", "text": "Navigated to https://example.com/docs" }
      ]
    },
    {
      "type": "tool_result",
      "tool_use_id": "toolu_01UvHU5cDyTZ2vXKf5wCkPqR",
      "toolset_name": "browser",
      "content": [
        { "type": "text", "text": "button \"Search\" [ref_4]" }
      ]
    }
  ]
}
```

Run the calls in the order they appear. Answer every one of them, because the Messages API rejects the next request when a call has no result.